**Q: If we route the cloud sessions in Claude Desktop's Code tab to our own self-hosted environment, nothing goes to Anthropic anymore, right?**

No. A self-hosted environment changes where Claude Code processes your code, but cloud sessions, including self-hosted ones, still send conversations and code context to Anthropic's API for processing.

In the Code tab, a session is one conversation with its own chat history, and the place where code is processed depends on the session type:

* **Local session**: Claude Code processes your code locally.
* **Cloud session**: processing runs on Anthropic-managed infrastructure, unless your organization routes these sessions to a self-hosted environment.

Claude Code's data handling guidance has the details on data retention, privacy, and compliance.